An infrastructure lead manages Claude Desktop installs for a startup through a third-party (3P) deployment with open network access and no folder limits. He hears that engineers can switch on an experimental mode by editing their own settings file, and he prefers to hold it back for now.

The feature is Code Mode (experimental), which Claude Desktop v19.9903.0 (2026-12-10) added to 3P installs that an organization manages. It was made available to people who turn it on in `settings.json`, under these conditions: `coworkEgressAllowedHosts` is `*`, and the organization limits neither folders nor built-in tools.

His deployment meets those conditions, so engineers could enable it. To keep Code Mode off, he adds `REPL` to the `disabledBuiltinTools` setting.